A 7x return in the first year of AI investment helped keep funding in place at a time when other discretionary work was being trimmed. The figure was tracked on purpose, through business cases whose ROI was then read back by President Mark Greatrex's team. It is the top-line result for Cox Communications, the broadband provider whose use of Claude with Accenture was profiled by Anthropic on June 29, 2026.